**An unrelated values change broke our Claude Enterprise MCP tunnel, and a teammate wants to revert to last month's Helm revision. The connect token was replaced and revoked since then. Any catch?**

Yes. Check which Secret that revision names before reverting. After an Owner has revoked the old connect token, don't roll back to any revision that names an old Secret. When you create the token's Secret yourself, its name is set in `tunnel.connectTokenSecret` in `values.yaml`, and a revision from before the replacement points at the Secret made for the revoked token.

Setting the old name again is the fallback only earlier, during the switch, when new pods don't become Ready and the old token is still active. The same caution applies to Argo CD and `kubectl apply`, including Kustomize.